**Surely a request body is a request body. Can't I feed my Bedrock captures to `drop_block_probe.py` with a first-party key?**

No. The probe is first-party only and cannot replay captures taken on Amazon Bedrock or Google Cloud Vertex AI.

To measure preserved-thinking drops on those platforms, run the account's own client and read `input_transformations` from its responses. A `thinking_dropped` entry with `reason: "prefix_binding_mismatch"` means the history before a thinking block was edited and the block was dropped. The check applies only to models with preserved thinking, such as Claude Sonnet 5.5. Platforms that offer these betas use the same names but take them differently, so consult the platform's own documentation on how to pass them.